# Code review: a usage dashboard for Claude Code self-hosted runners

The change under review adds Prometheus panels for runners, the processes that execute Claude Code cloud sessions in a self-hosted environment (public beta on Team and Enterprise plans). The submitted queries:

```promql
# Panel 1: fleet sessions started
claude_code_self_hosted_runner_sessions_started_total

# Panel 2: Slack sessions started
sum(claude_code_self_hosted_runner_sessions_started_total{client_platform="claude_in_slack"})

# Panel 3: locked runners
claude_code_self_hosted_runner_locked_account
```

**Panel 1 shows no total.** This counter tracks session child processes spawned over a runner's lifetime, with one series per origin in `client_platform`: values such as `web_claude_ai`, `ios`, `android`, `desktop_app`, and `claude_code_cli`, plus `unknown` when the server sent none. Wrap it in `sum()` for the fleet figure.

**Panel 2 can undercount.** A Slack session is labeled `claude_in_slack` or `claude-in-slack`, depending on which Slack integration created it, and the exact match catches only the first spelling. The corrected queries:

```promql
sum(claude_code_self_hosted_runner_sessions_started_total)
sum(claude_code_self_hosted_runner_sessions_started_total{client_platform=~"claude[-_]in[-_]slack"})
```

**Panel 3 misses some locked runners.** `claude_code_self_hosted_runner_locked_account{email}` shows up only after the runner has locked to a user and a session token with an `act.email` claim has been issued. A runner locked to a Claude Tag agent never publishes it, because those session tokens have no `act.email`. Rename the panel to say that it covers runners locked to users.

**Panel 3 also stores email addresses.** The value of the `email` label is the account email. If the metrics store is broadly readable, drop or hash that label at scrape time, for example with Prometheus `metric_relabel_configs`.